Midway through a cost search for a construction-estimate assistant on the Claude API, a new analyst takes over the cost spreadsheet and rebuilds its formulas. Round four suddenly looks far cheaper than round three, although the change under test was small.

The likely suspect is the pricing basis, meaning the set of assumptions that turns token usage into money. A single run's reported cost can diverge severalfold from one basis to another, so rounds priced differently cannot be compared. The basis should be locked and stated before the search starts, covering three choices:

- which price sheet is used;
- whether accounting is cache-adjusted or flat;
- whether promotional or standard pricing applies.

The team writes those choices into the plan, reprices all earlier rounds on the same basis, and judges its registered cost margin only at that stated basis.